A platform engineer supports a mixed fleet of machines, and on several of them Claude Code installs but will not run. The error text points to the cause in each case. A binary here is the compiled `claude` program.

- `Error loading shared library`: the binary is the wrong variant for that system.
- `Illegal instruction`: there is an architecture or CPU instruction set mismatch.
- `cannot execute binary file: Exec format error` in WSL, the Windows Subsystem for Linux: this points to a WSL1 native-binary regression.
- `dyld: Symbol not found`, `dyld: cannot load` or `Abort trap` on macOS: these indicate binary incompatibility.

She labels the tickets accordingly. The Mac that prints `dyld: cannot load` goes under binary incompatibility, the build server that prints `Illegal instruction` goes under CPU or architecture mismatch, and the WSL user's `Exec format error` goes under the WSL1 regression.